Copying a working command seemed like the quickest start. An engineer at a bike-share company took the cURL request that triages rider complaints with `claude-opus-5-6`, which runs on a key covering the whole organization, and adapted it into a call to Anthropic's Admin API. The complaint triage works, but the adapted call is refused. Among the lines carried over was this one:

```bash
-H "anthropic-workspace-id: wrkspc_..."
```

That line must be deleted from the new command. The `anthropic-workspace-id` header carries a workspace ID and is required on Claude API requests made with an organization-scoped key, which is why the triage request to `/v1/messages` has it and should keep it. Admin API requests are the exception: they refuse the header. The scope of the key does not change this, so an Admin API request goes out without `anthropic-workspace-id` even when the key spans the organization.